Amazon Bedrock (bedrock-runtime) identifies Claude Mythos 5.2 with a longer model ID than the model's other platforms do:

```
global.anthropic.claude-mythos-5-2
```

The Claude API, Microsoft Foundry and both Claude Models on Google Cloud offerings (Google managed and Anthropic managed) take `claude-mythos-5-2` with no prefix. Bedrock does not change the access rule: Mythos 5.2 remains limited to organizations verified through Anthropic's verification programs.